`input_type="document"` causes Voyage AI to prepend `"Represent the document for retrieval: "` to each input text prior to embedding. It is the setting for the corpus side of a retrieval task. A passage beginning "Apple's conference call to discuss fourth fiscal quarter results..." is therefore embedded as "Represent the document for retrieval: Apple's conference call to discuss fourth fiscal quarter results...". With the Python `voyageai` package:

```python
import voyageai

vo = voyageai.Client()
documents = ["Apple's conference call to discuss fourth fiscal quarter results..."]
doc_embds = vo.embed(documents, model="voyage-4", input_type="document").embeddings
```